**A trailing slash can't matter in an issuer URL, can it? The Claude Console says `jwt_issuer_mismatch`, but the URL I registered differs from my Idira SWA token's `iss` only by a final `/`.**

It matters. In Workload Identity Federation, the federation issuer's `issuer_url` has to be the exact value of the `iss` claim in the JWT-SVID, the short-lived token that Idira Secure Workload Access (SWA) issues to your workload. First decode the token where the workload runs and confirm that `iss` is your SWA trust domain's issuer URL. If it is, copy that value into `issuer_url` character for character, keeping any trailing slash it has. Then retry the call and check the **Authentication events** tab for a successful exchange.